# How to format files automatically after Claude Code edits them

Auto-formatting after edits is the most common hook in Claude Code. A hook is a command tied to an event in Claude Code's lifecycle, and these steps set one up for a project that formats with Prettier.

**1. Make sure `jq` is available.** The Prettier command below depends on it.

**2. Open `.claude/settings.json`.** You create hooks by editing the settings file yourself: choose an event, add a matcher if the hook should apply only to certain tools, and supply the command.

**3. Add the hook.**

```json
{
  "hooks": {
    "PostToolUse": [
      {
        "matcher": "Edit|Write",
        "hooks": [
          {
            "type": "command",
            "command": "file=$(jq -r '.tool_input.file_path') && npx prettier --write -- \"$file\""
          }
        ]
      }
    ]
  }
}
```

Here the event is `PostToolUse` and the matcher is `"Edit|Write"`, so the command fires after Claude uses either the Edit tool or the Write tool. A project that relies on a different formatter keeps the same event and matcher and runs its own formatter in the command.

**4. Confirm that the hook is registered.** Type `/hooks` inside Claude Code and look for the new entry. That command shows your configured hooks as a read-only list, so any correction goes back into `settings.json`.

**5. Try it.** Ask Claude to edit a file, then open the file and check that it was reformatted.